**A single board-prep automation sounds too generic for a portfolio of 130+ companies. My guess is that Airtree adds per-company detail some other way in Claude Cowork. Is that right?**

Yes. Alongside its board meeting preparation Skill, the venture capital firm Airtree has another Claude Cowork Skill that pulls in company-specific insights. Skills are what Airtree's staff create to automate routine tasks. Partner Jackie Vullinghs told Anthropic that this second Skill adds four things: business model context, key financial metrics, the competitor set, and recurring watch items specific to that company. The preparation Skill, by contrast, reads board materials in Google Drive, searches Slack and the web, and compares its findings with the previous board preparation.